# Design note: choosing tags and values for Claude project tags

Project tags, a beta feature on Claude Enterprise plans, let an organization report spend in Claude projects by its own codes. A *tag* is the category, such as `cost_center`, and a *value* is the code assigned to one project, such as `CC-1042`. Several limits should shape the scheme before an Owner creates anything.

**One dimension per tag.** A project can carry up to 16 tags, so `cost_center` and `client_matter` can sit side by side on the same project. Each tag takes a single value per project, which means one project's spend can't be divided between two cost centers.

**Names are permanent.** Renaming tags or values isn't part of the beta, so settle on spelling first. Tag names are lowercase with no spaces.

**Values have a format.** A value may be as long as 256 characters, and spaces and commas are accepted. Claude rejects a value that depends on invisible characters; combined emoji and some Persian or Sinhala words fall into that group.

**Everyone can read them.** Every user in the organization sees tag names and values. Sensitive information doesn't belong in either.

**Claude doesn't validate codes.** Selecting "Predefined values only" restricts users to a list that the Owner supplies, while "Any value" lets them enter their own. In neither case is a value compared with the organization's finance systems, so the accuracy of the list depends on the people who maintain it.